Full-detail instructions in the system prompt counter a rare problem with Claude Opus 5.6: it is more concise than Claude Opus 5.5, and its writing is occasionally too terse for detailed work such as legal review. Developers who need more detail can add this text:

```text
Do not set yourself a word, page or item target. Keep each point tight, but never shorten the work by leaving points out: the reader uses it as the full record and will not re-read the sources, so anything omitted is lost to them. Keep any summary short and let the body run as long as the material needs.
```

It lengthens responses and raises cost, so it is not a default addition.